**Q: My understanding is that the clinical trial protocol skill cites a different CFR part for drugs than for devices. Do I have that right, and what else is on the regulatory list?**

You do. In the regulatory references for Section 11, Anthropic's clinical trial protocol skill lists 21 CFR Part 312 for drugs or 21 CFR Part 812 for devices, where CFR is the Code of Federal Regulations.

Alongside that choice, it lists 21 CFR Part 50 (Protection of Human Subjects) and 21 CFR Part 56 (Institutional Review Boards). It also names ICH E6(R2), the Guideline for Good Clinical Practice dated November 2016, and the WMA Declaration of Helsinki from 2013. Claude then adds further FDA or EMA guidance relevant to the intervention or indication, for 5-10 regulatory references in all.